The S&P Global Plugin is a partner-built plugin in Anthropic's anthropics/financial-services GitHub repository, at plugins/partner-built/spglobal. It brings S&P Global's financial data and analytics into an AI workflow through a set of pre-built skills. Its README names the intended users as financial professionals who want AI-assisted research, analysis and document generation grounded in S&P Global data.